A starred project that a member never created may show up in the Claude sidebar on a Team or Enterprise plan, with a name beginning with "Ask". The star is a default that applies whenever the organization has enterprise search enabled. Members who would rather not keep it in view can open the "..." menu beside the project, where the "Unstar" option unstars or hides it.